**`claude_plugin_created`, `claude_plugin_version_created`, `claude_plugin_updated`: what's the difference?**

All three are Compliance API Activity Feed events for Claude Enterprise plugins, and each has its own trigger:

- `claude_plugin_created`: a plugin comes into existence through an upload, whether by the Plugins API or in claude.ai, or through an accepted request to publish.
- `claude_plugin_version_created`: a version is stored.
- `claude_plugin_updated`: a new version is uploaded to a plugin that already exists.

Git synchronization is the exception to remember. When a synchronization creates a plugin, the feed shows only `claude_plugin_version_created` for it, and `claude_plugin_created` never appears. Code that detects new plugins from `claude_plugin_created` alone misses those plugins.